Each setup concern in the Zoom Meeting SDK Client View quick start maps to one option. Detecting SharedArrayBuffer automatically is done with `disableCORP: !window.crossOriginIsolated`. Applying media dependency fixes automatically takes `patchJsMedia: true`, and cleaning up when the page unloads takes `leaveOnPageUnload: true`. A page for external links is named in `externalLinkPage`, for example `'./external.html'`, while `leaveUrl` gives the URL to redirect to after leaving. Outcomes go to the `success` and `error` callbacks. All of these are passed in the object given to `ZoomMtg.init()`.